An interior-design assistant on `claude-fable-5-2` keeps a list of backup helper models for layout planning: `claude-mythos-5-2` first, then `claude-fable-5-1`, then `claude-opus-5-5`. The first entry works, and both backups produce a 400.

Those helpers are advisors in the Claude API advisor tool (beta, header `anthropic-beta: advisor-tool-2026-03-01`), and the assistant's own model is the executor. A `claude-fable-5-2` or `claude-mythos-5-2` executor accepts exactly two advisors, `claude-mythos-5-2` and `claude-fable-5-2`. Every other model returns a 400, and that includes `claude-fable-5-1` and `claude-mythos-5-1`. The only usable alternative here is therefore:

```json
{"type": "advisor_20260301", "name": "advisor", "model": "claude-fable-5-2"}
```

Switch advisors only in new conversations, since changing the tool's `model` invalidates thinking blocks already in the history. Both executors also reject forced `tool_choice`, so ask for the consultation in the prompt.